Patrons of a public library ask a research assistant to search the catalog, the newspaper archive and the local history index. None of these searches depends on another, and the developer wants Claude to request them together so that patrons wait less.

This is parallel tool use in the Claude API: several tool calls in one response. For Claude 4 and later models, one line added to the system prompt encourages it:

```text
For maximum efficiency, whenever you need to perform multiple independent operations, invoke all relevant tools simultaneously rather than sequentially.
```

Those models already make parallel calls by default when a request benefits from multiple tools, and the line increases the likelihood. Should the default prove insufficient, a stronger and longer system prompt wrapped in `<use_parallel_tool_calls>` tags is recommended. It adds instructions such as "Prioritize calling tools in parallel whenever possible."